Someone new to a pottery studio's booking backend expects all the file handling for its Claude agent to hang off one object, and goes looking for upload, download and detach in the same place.

In the Anthropic Java SDK, the file calls used with Claude Managed Agents (beta) sit in three namespaces:

| Namespace | Calls |
|---|---|
| `client.beta().files()` | `upload`, `list` |
| `client.files()` | `download` |
| `client.beta().sessions().resources()` | `add`, `list`, `delete` |

A resource is something attached to a session, such as a file or a GitHub repository. The studio uploads its kiln timetable with the first namespace, attaches or detaches it with the third, and fetches the agent's finished class plan with the second.

Two different `list` calls exist. `client.beta().files().list(...)`, given `.scopeId(session.id())` and `.addBeta("managed-agents-2026-04-01")`, returns mounted files and output files. `client.beta().sessions().resources().list(session.id())` returns the resources attached to the session. Only `download` is called without `beta()`.